# Two Ways to Create a Claude Code Plugin Agent: A Comparison

The agent-development skill in the plugin-dev toolkit (`anthropics/claude-plugins-official`) offers two methods for producing an agent, an autonomous subprocess defined in a Markdown file with YAML frontmatter. One is AI-assisted generation, built on a prompt pattern extracted from Claude Code. The other is manual creation.

**AI-assisted generation.** The author describes the agent and has a model draft it. The prompt asks the model to extract the core intent and responsibilities, design an expert persona for the domain, create an identifier, and write a description with triggering conditions and a short prose summary of trigger scenarios. It also asks for a system prompt with clear behavioral boundaries, specific methodologies, edge case handling, an output format and a "When to invoke" section listing 2-4 trigger scenarios as prose bullets. The result is JSON with three fields, `identifier`, `whenToUse` and `systemPrompt`, which then has to be converted into an agent file with frontmatter. The complete template is in `examples/agent-creation-prompt.md`.

**Manual creation.** The author works through seven steps:

1. Choose an identifier (3-50 characters, lowercase, hyphens).
2. Write a description with examples.
3. Select a model, usually `inherit`.
4. Choose a color for visual identification.
5. Define tools, if restricting access.
6. Write the system prompt.
7. Save the file as `agents/agent-name.md`.

**Where they differ.** Generation ends in JSON that still needs conversion, while the manual route ends directly in a saved file. The JSON's three fields hold no model, color or tools value, whereas the manual steps cover each of those three explicitly.